Arguments to `ant profile set` in the Claude Platform `ant` CLI come in two kinds. The key and the value are positional, key first. The profile to edit, which is a named sign-in record, is given through the `--profile` flag.

```bash
ant profile set workspace_id wrkspc_01... --profile other-ws
```

Here `workspace_id` is the key, `wrkspc_01...` stands for the workspace ID, and `other-ws` is the target. This example alters only the profile config. Credentials already issued for `other-ws` are not rebound until a new `ant auth login` under that profile.